The product manager of a fitness app wants members to ask things in their own words and get replies, and she wants the app to notice who is frustrated or who prefers short morning workouts. Today an intern reads feedback and tags it by hand.

Two Claude capabilities map to those goals. A reference answer in the evaluation set of the Claude Cookbook's Retrieval Augmented Generation guide (published July 2, 2024) named question answering and text analysis as the capabilities that enable interactive systems and personalized experiences, with text analysis including understanding sentiment and preferences. Question answering suits the member chat, and text analysis suits the tagging of mood and workout preferences.

In the guide's recorded run, the Claude 3.5 Sonnet judge rejected a Claude 3 Haiku answer that named text and code generation and tool use instead, since those valid capabilities were not the ones the reference identified.